Deciding whether a Claude Managed Agents turn was declined by a safety classifier comes down to looking for the value `refusal` in two places, and one match is enough. When `session.status_idle` arrives, compare that value against `stop_reason.type` and against `stop_details.type`. In this TypeScript expression, `stopReason` and `stopDetails` are local variables holding the `stop_reason` and `stop_details` values.

```typescript
const refused =
  stopReason?.type === "refusal" || stopDetails?.type === "refusal";
```